Following an old runbook, a systems administrator named Beth opens her Claude for Government organization's admin portal to create a key for a new log tool. The menu item the runbook names is gone, and once she finds the right page, the key she creates begins with different characters than the older ones.

Nothing is broken. Release 2026.11.10.2 of Claude for Government changed the organization admin portal's **Compliance API** page to **Admin API keys**. Keys created there now start with a different prefix.

Existing keys kept working, so Beth doesn't have to replace the keys her other tools already use. She should update the runbook with the new page name, and check any script of hers that recognizes a key by its first characters, because new keys won't match the old prefix.